A guest notice from Claude in a Slack group direct message, where an answer was expected, points to a Slack guest in the conversation. Outside Enterprise Grid, Claude Tag applies its guest setting to such conversations, and the default value, `Restrict`, produces that notice. A missing answer can have other causes: a participant joined from another company through Slack Connect, the workspace is still set to Legacy, or the conversation is on Enterprise Grid and its members have no workspace in common. Claude Tag leaves the group direct message unanswered in each of those cases.